A veterinary clinic chain wants staff to ask Claude about appointment slots held on an internal MCP server. The person who installed the connection copied a domain from an old staging note, and setup saved it. Now a colleague suggests working around the bad value by hand.

For an MCP tunnel in Claude Enterprise, a wrong domain or ID has its own fix: correct the value that setup stored. Setup here means the setup component of the tunnel stack, the software that runs alongside the proxy and the tunnel client on the clinic's pods or hosts. The Claude Platform procedure is titled "Wrong domain or ID", and it applies to either kind of value.

A second tunnel would use up room, since an organization can have 10 tunnels that aren't archived.